`cache_control`, added once as a field of the request body, turns on automatic caching in the Messages API. The feature launched on February 19, 2026 and was available on the Claude API and Microsoft Foundry. With that single field, the system cached the last cacheable block and moved the cache point forward as a conversation grew, so no manual breakpoint management was required. It also worked alongside existing block-level cache control, which remained the route to fine-grained optimization.